**We're adding two dropdowns to an admin page: pick a Claude skill, then pick its version. What populates each?**

The Claude Platform Skills API has one list operation for each level. Fill the first dropdown from List Skills:

```
GET /v1/skills
```

Once the user has chosen a skill, put its ID into List Versions to fill the second:

```
GET /v1/skills/{id}/versions
```

The two calls differ in scope. List Skills covers skills and has no path parameter. List Versions covers the versions belonging to the one skill named by `{id}`, which means the second dropdown can only be loaded after a skill is selected and has to be reloaded when the selection changes.